**Will resending the transcript eat the allowance?**

Developers building tool loops often worry that posting the whole conversation on each call multiplies the token spend Claude is pacing against. It does not. The repeated part of the payload is not deducted again, because the count covers what the model sees, namely its thinking, its tool calls and their results, and its text. This is how a task budget works on the Claude API. It is configured as `output_config.task_budget`, is advisory and not a hard cap, and is in beta under `task-budgets-2026-03-13`.